**Q: What does the `search-discovery` skill in Anthropic's commerce-agents repo cover, and when does it not apply?**

It belongs to the shopping agent, the agent a business embeds in its app for customers, and it lives at `shopping-agent/skills/search-discovery/SKILL.md` in the `anthropics/commerce-agents` GitHub repository. Its job is to turn a described need into a shortlist and a pick. The skill's description names four kinds of need: one with several constraints, a gift, a choice between candidates already in view, and a search that came back empty or sold out.

The description also sets a limit. The skill is "Not needed when one search for the thing the customer named answers the request."